The context window, in the Claude Academy course "AI capabilities and limitations", is a large language model's working memory: everything it can pay attention to right now, and nothing else. The course treats it as a hard-edged limit. Its Working Memory lessons cover what fits, what quietly falls off the edge, why attention isn't uniform across a long document, and why a fresh session doesn't remember the last one.